**Default output of `claude -p --cloud <session-id>`**

When the Claude Code command `claude -p "your message" --cloud <session-id>` sends a message to a cloud session, it prints `Sent to cloud session.`, then the session ID, then a claude.ai/code link for viewing the session. Claude's reply is not part of the output, since the command exits without waiting for it.

```
Sent to cloud session.
Session ID: session_01HJKLMNOPQRSTUVWXYZ
View: https://claude.ai/code/session_01HJKLMNOPQRSTUVWXYZ?from=cli&m=0
```